Correct SDK usage patterns, type safety, security practices and documentation completeness are four qualities a developer may want reviewed in a Claude Agent SDK application. A plugin on the Claude marketplace ships agents built for this review, which its listing calls verification agents and says will "thoroughly check" the application in each of those areas. The plugin that includes them is Agent SDK Dev, the Claude Agent SDK Development Plugin.